**Q: We've got two open PRs from the same commit, both aimed at protected branches. One has all its approvals, so Agent Approval Check should turn it green regardless of the other, since statuses belong to each PR. Am I wrong?**

Yes, because GitHub commit statuses attach to a SHA, not to a PR. A green status on one PR would also unblock the other. Agent Approval Check (anthropics/claude-code-action) therefore has a sibling-PR guard: it withholds `success` while another open PR to a protected base shares the same head commit.

The guard also refuses to post any status on a PR whose base isn't in `protected_bases`, the input listing the base branches the check gates. That input defaults to the default branch.